**Self-paced and no-prompt looping on Bedrock, Vertex and Foundry**

Developers who run Claude Code through Bedrock, Vertex or Foundry can use self-paced dynamic mode and the no-prompt autonomous default as of release 2.1.248. That release made both of them always available, with those three providers named as included. Both behaviors belong to the same slash command in Claude Code, which is `/loop`.